**What a bare `Anthropic::Client.new` reads**

`Anthropic::Client.new`, given no arguments, is the default constructor form in the Anthropic Ruby SDK. The client it returns takes its credentials from the environment: `ANTHROPIC_API_KEY`, or `ANTHROPIC_AUTH_TOKEN`, or a profile created by `ant auth login`. This form is the preferred one for local development, and a key should not be hardcoded in the program. One caveat applies to the profile option: through at least gem 2.22.0, the client never renews an `ant auth login` sign-in.

```ruby
require "anthropic"

client = Anthropic::Client.new
```